When Leila, a business student, thinks about her own AI habits, everything seems justified. Then a classmate admits to generating his half of their joint report, and she is annoyed. She suspects she judges herself more gently than she judges others.

The Foundation Building exercise in Lesson 5 of Claude Academy's AI Fluency for Students asks learners to consider the perspectives of others, in addition to their own values. It poses four questions:

- How would you want your classmates to use AI?
- What would you think if your professor used AI in different ways?
- How would you want employees to use AI if you were an employer?
- What uses of AI would make you uncomfortable if others did them?

Leila can jot her answers offline, then compare them with her own behavior as she drafts her personal AI policy.